**Q: We bought Claude through AWS Marketplace, so I assume we configure Claude Code for Bedrock. Correct?**

Not necessarily, because Claude Code treats two AWS routes as separate providers.

Amazon Bedrock applies when you use Claude models from the Amazon Bedrock model catalog. For that route, set `CLAUDE_CODE_USE_BEDROCK`. The Mantle endpoint, selected with `CLAUDE_CODE_USE_MANTLE`, has the same feature availability as Bedrock.

Claude Platform on AWS applies when you bought Claude through AWS Marketplace but call the Anthropic API. For that route, set `CLAUDE_CODE_USE_ANTHROPIC_AWS`.

If your Marketplace purchase has you calling the Anthropic API, the second variable is yours. The two routes differ in features: web search works on Claude Platform on AWS but not on Bedrock, while GitHub Actions works on Bedrock but not on Claude Platform on AWS.